**Why Claude Desktop ignores an API key that works in the Claude Code CLI**

An API key exported in the shell can authenticate the Claude Code CLI while having no effect in Claude Desktop or a cloud session. Those two use OAuth, apart from desktop sessions on a third-party inference configuration, which authenticate with the credential of that configuration. The VS Code extension, the Agent SDK, and GitHub Actions wrap the CLI, so they honor what it honors. The three credential sources scoped this way are `ANTHROPIC_API_KEY`, `ANTHROPIC_AUTH_TOKEN`, and the key-returning script set in `apiKeyHelper`.